Three namespaces with "Beta" in their names tripped up an intern on a wedding-planning app's C# team. She imported one, expected everything experimental in the Claude SDK to appear, and still could not find the constants a teammate had mentioned.

The Anthropic C# SDK splits its beta material by purpose. Shared beta constants are in `Anthropic.Models.Beta`. Beta request and response types, such as `BetaMessage` and the `MessageCreateParams` used with `client.Beta.Messages.*`, are in `Anthropic.Models.Beta.Messages`. Beta helper utilities, including `BetaToolRunner` for automatic tool execution loops, are in `Anthropic.Helpers.Beta`.

These are separate namespaces, so a file that draws on all three imports all three:

```csharp
using Anthropic.Models.Beta;          // shared beta constants
using Anthropic.Models.Beta.Messages; // beta request/response types
using Anthropic.Helpers.Beta;         // BetaToolRunner, beta helpers
```